**We treat any multi-second silence in a Claude stream as a hung connection and retry. Since enabling progress updates, that alarm fires often. Is something broken?**

A pause at that point is expected. Progress updates are the short notes Claude writes between tool calls, shown on the Messages API with `thinking.display` set to `"updates"` and the beta `thinking-display-updates-2026-08-18`. When you stream a response from a supported model such as Claude Opus 5.5, a gap of several seconds ahead of an update is normal behavior.

A stall detector that trips on a few quiet seconds will therefore flag healthy streams. Give it enough room for that gap, and don't read the delay before an update as a failure on its own.